To let Claude on Amazon Bedrock find out what time it is, you can write a tool function, which is plain Python code that runs when Claude needs more information. Calling `datetime.now().strftime(date_format)` produces the timestamp, and `"%Y-%m-%d %H:%M:%S"` works as a sensible default format:

```python
from datetime import datetime, timedelta

def get_current_datetime(date_format="%Y-%m-%d %H:%M:%S"):
    return datetime.now().strftime(date_format)
```

The parameter is well named, the function delivers just what it promises, and its descriptive name is `get_current_datetime`.